A validation rule in an insurance broker's ingestion pipeline insists that every field called `organization_id` begin with `org_`. It passed for months on Claude Enterprise chats, projects and activity events. On the day the team began ingesting organization settings, the rule rejected every new row.

The rule assumes one format where the Compliance API has two. On Activity Feed, chat, and project records, `organization_id` is the `org_`-prefixed form, which most other Anthropic APIs also use. In the Effective organization settings response, `organization_id` is the bare UUID, the same value as `uuid` from List organizations.

The developer should expect a bare UUID for settings. For chat and project records, `organization_id` is deprecated, and the pipeline should read `organization_uuid` instead. That field carries the same UUID, and it is also present on Activity Feed and session records.